"Without undue delay" is vague as a breach notification standard, so a Data Processing Agreement should fix both a timeline and the trigger that starts the clock, whether "discovery" or "confirmation". Security language has a similar weakness: a promise of "appropriate technical and organizational measures" is empty unless there is an annex, and that annex should point to specific controls or standards. Both judgments come from the core-terms table of dpa-review, a skill in the privacy-legal plugin of Anthropic's claude-for-legal GitHub repository.